# Advice Column: "Should I Just Swap In a Cheaper Model?"

> Our Claude-powered ticket router has a solid eval and costs too much per request. I plan to use `/claude-api hillclimb`, switch to a smaller model in round one, and let that model suggest the prompt fixes. Sound right?

You have spotted a real lever. For a cost goal, as for a latency goal, model choice and API parameters such as `effort`, `max_tokens` and caching usually matter most. Declare each one in or out of scope before the first round, so the loop neither skips nor assumes them.

The model swap is not the opening move, though. When cutting cost is the objective itself, rather than a cap on what the loop may spend, the levers are searched in this order:

1. Caching health
2. Prompt audit
3. A model × effort staircase walk
4. A prompt climb on the frozen model
5. A down-left re-probe
6. A registered joint confirm

Your smaller model gets evaluated at stage three, together with `effort`, and the prompt climb waits until the model is frozen.

That order comes from the `/claude-api` skill's cost-hillclimb guide, which also supplies pre-registered adoption gates and stopping rules specific to cost. The skill has a separate cost-optimization checklist for people with no eval. You have an eval and are running the loop, so the cost-hillclimb guide is the one to follow.

As for who suggests the fixes, nothing ties that job to the model being scored. The model that reads transcripts and proposes changes can be a different one, and using a stronger model for diagnosis is often worth it.